`aio-inclusion-control-review` is a skill in the Automations.app AEO & AI Overview Optimizer plugin for Claude. It begins with a site's intended participation in Google Search generative AI features. According to the listing, it maps that intention to property-level inclusion evidence, inheritance and risks, and to a decision that is reversible and reviewed by the owner.